Upgrading again after a Docker Compose rollback of self-hosted Claude Managed Agents to 0.16.x or earlier deletes certain session volumes. The affected volumes belong to sessions that were archived, deleted, or lost in a database restore. Having idle cleanup off, the setting that otherwise preserves idle sessions' `/workspace` files, gives them no protection. Copy those volumes before you start the upgrade.